**My manager said "get Claude API spend down, I don't care how." That covers dropping the effort setting without mentioning it, right?**

I wouldn't read it that way. Effort is a tradeoff lever, like budgets, model choice and multi-model architectures: it saves money by giving up some capability. A general request for a lower bill is not acceptance of lower accuracy.

Run the change against your eval, then show your manager two numbers together: the saving and the measured quality cost. Apply it only after an explicit yes to that pair. Until the eval runs, the quality cost is unknown, so any earlier estimate should be carried as a range. The eval itself spends API money, so get that run approved as well.